Step 4 of the clinical-trial-protocol skill (anthropics/healthcare repository, by Anthropic) has six required files:

- `waypoints/intervention_metadata.json`, which must contain the `protocol_template` field from Step 2
- `waypoints/01_clinical_research_summary.json`
- `waypoints/02_protocol_foundation.md`, holding Sections 1-5 from Step 2
- `waypoints/03_protocol_intervention.md`, holding Sections 6-7 from Step 3
- `waypoints/02_protocol_metadata.json`, which must show step_3_status "completed"
- `scripts/sample_size_calculator.py`, used for the sample size calculation

Five of them sit in the `waypoints/` folder, and the sixth is a Python script.